**How to Prepare to Use the Productive Connector with Claude**

The Productive connector, found on the Claude marketplace at claude.com/marketplace/plugins/productive-io, is meant for running projects, tasks, time tracking, budgets and invoicing in a Productive workspace straight from a chat with Claude. These steps follow the access rules given in its listing.

1. **Have your own Productive login ready.** Every user connects individually with a personal Productive login. The resulting connection authorizes access to that account only, so a colleague who wants to use the connector makes a separate connection.

2. **Choose the organization.** A single connection covers one Productive organization at a time. Decide which organization you want Claude to work in before connecting.

3. **Review your permissions in the Productive app.** The listing says that Claude respects the same permissions you have there, so those permissions determine what you can expect from chat.

4. **Decide whether to test first.** According to the listing, Claude works with your live Productive data. A separate Sandbox server is available for testing without touching that live data, which makes it the place to try requests before running them on real records.

5. **Add the connector.** The marketplace page has an "Add to Claude" button, which opens in a new tab.